The browser's own viewer handles PDF documents in a hillclimb `report.html`, inside an embed that the reader can scroll. Web pages get different treatment: the report places them in a scrollable iframe with sandboxing. In state schema v2 for the claude-api skill's eval reports, these two displays correspond to the values `pdf` and `html` in the `kind` field of an `Attachment`, the artifact object in `state.json`.

```json
{ "kind": "html", "ref": "inputs/landing.html" }
```